# How to keep a Claude Code teammate working until the build exists

In a Claude Code agent team, a teammate goes idle after it finishes its turn. The `TeammateIdle` hook event runs just before that happens, so a hook can act as a quality gate. These hooks don't support matchers and fire on every occurrence.

**Step 1: write the check.** This script looks for a build artifact and refuses to let the teammate stop without it:

```bash
#!/bin/bash

if [ ! -f "./dist/output.js" ]; then
  echo "Build artifact missing. Run the build before stopping." >&2
  exit 2
fi

exit 0
```

The `>&2` redirect matters. On exit code 2, the teammate receives the stderr message as feedback and continues working. When `./dist/output.js` exists, the script exits 0 and raises no objection.

**Step 2: use JSON if it suits the hook better.** A blocking decision has the same effect as exit code 2. The teammate receives the text of `reason` and keeps going:

```json
{"decision": "block", "reason": "Build artifact missing. Run the build before stopping."}
```

**Step 3: know the override.** A third response works in the opposite direction:

```json
{"continue": false, "stopReason": "Stopping this teammate here."}
```

With `"continue": false`, the teammate goes idle even if another of your `TeammateIdle` hooks blocks. The artifact check from step 1 therefore holds the teammate only when no other `TeammateIdle` hook returns this JSON. The `stopReason` text appears in the teammate's transcript, which is the place to look when a teammate stopped although the build was missing.